**Clearing a project's local Claude Code data**

Claude Code keeps local state for each project, including transcripts, prompt history lines, file-edit history, task lists, debug logs, and an entry in `~/.claude.json`. Deleting that state is the job of `claude purge`. A path selects the project, leaving the path out brings up an interactive list, and `--all` targets every project. To preview before anything is deleted, add `--dry-run`, as in `claude purge ~/work/repo --dry-run`. Item-by-item confirmation comes from `-i` or `--interactive`, while `-y` or `--yes` skips the confirmation.